The configured inference provider does receive whatever Claude reads from its memory notes in Claude Desktop on third-party (3P), since that text joins the session and is sent along with the conversation. The Markdown files behind those notes aren't synced to any server by the app, though an export by the user or a copy by an administrator takes them off the device. On disk, they are located under `local-agent-mode-sessions/.../memory/memory/`.